`ip_allowlist_enabled` is an optional boolean on the Compliance API activity `org_ip_restriction_updated`, listed by `GET /v1/compliance/activities`. It gives the state of the organization's IP allowlist after the change: true means the allowlist is turned on, and false means it is turned off. The field is absent in two cases: when the change did not turn the allowlist on or off, and when the activity was recorded before the field was added.